**Q: What happens when a skeptic reviewer rejects a row in the gap inventory? Does Claude keep arguing until someone gives in?**

No, there is only one retry. Under the gap inventory prompt in Anthropic's Claude Code Migration Kit, two skeptic reviewers attack each batch of proposed entries. If a reviewer refutes an entry with evidence, Claude is to revise it once and resubmit it. If the entry is still contested after that, the row is marked UNKNOWN. The prompt's rule here is "No guessing": the UNKNOWN row goes into the table together with the question that the human needs to answer.